Finance managers at a manufacturing firm want a morning summary posted to chat and a way to accept or refuse expense claims with a button. Rosa, the firm's integration engineer, needs a starting example for both.

Zoom's zoom-erp-chatbot-sample is the match, according to the Team Chat sample selection guide in the Zoom plugin for Claude. The guide recommends it for developers who are building enterprise integrations, need scheduled notifications or want approval workflows. ERP stands for Enterprise Resource Planning, and the sample integrates the Oracle ERP API. Its scheduled alerts use `node-cron`, with `cron.schedule('0 9 * * *', ...)` sending a daily report at 9 AM. Its approval message carries "Approve" and "Reject" buttons whose clicks arrive as `interactive_message_actions` events. The plugin rates it Advanced, and Rosa can find it at https://github.com/zoom/zoom-erp-chatbot-sample.